**Getting Claude to read a Slack channel again**

Claude Tag, which brings Claude into Slack, can stop reading a channel. A team used to Claude picking up posts without a tag then needs a way to get a response and to have Claude resume following the channel. A single action covers both needs: post a message in that channel that mentions `@Claude`. Claude answers the message and goes back to reading the channel.